**A run ended during a network outage**

If a workflow run finishes while your client is offline, reopening the Claude Managed Agents (beta) event stream won't show you that ending. Anything emitted before the new connection opened is never resent on it. A workflow run is one execution of a program the agent wrote to direct other agents. Fill the gap by listing the session's past events and giving each event type you need its own entry in the `types` filter (curl: `types[]`; CLI: `--type`; C# and Go: `Types`).